A platform engineer at a logistics firm manages her company's Anthropic organization as code and wants to see what one particular role is allowed to do. The Anthropic Terraform provider has a data source for this, `anthropic_rbac_role_permissions`, which lists the permissions of a single RBAC (role-based access control) Role. Its one required argument is `rbac_role_id`, a string holding the ID of that role.

```hcl
terraform {
  required_providers {
    anthropic = {
      source = "anthropics/anthropic"
    }
  }
}

data "anthropic_rbac_role_permissions" "dispatch" {
  rbac_role_id = var.rbac_role_id
}
```

Running `terraform init` installs the provider from the Terraform Registry, and `anthropics/anthropic` is its only official source address. The provider is in public beta, so she should expect that breaking changes may require updates to this configuration.